Form encoding is what an OAuth token endpoint gets by default when a self-hosted Claude Managed Agents server exchanges an assertion under the `oauth_exchange` supplier; setting `encoding` to `multipart` changes it. Requested scopes go in `scope`, separated by spaces. As many as 16 additional parameters fit in `params`, and extra headers go in `headers` with every value quoted; both maps are file-only. None of these replaces the two required keys, `token_url` for the endpoint and `grant_type`, such as `urn:ietf:params:oauth:grant-type:jwt-bearer`. All of them belong under `inference.credentials.exchange`.